The `.mcp.json` file of `engineering-workflow`, an example plugin in the create-cowork-plugin skill of Anthropic's knowledge-work-plugins repository, declares three MCP servers under `mcpServers`. Every entry has a `type` and a `url`. The `linear` server uses type `sse`, while `github` and `slack` use type `http`:

```json
{
  "mcpServers": {
    "linear": {
      "type": "sse",
      "url": "https://mcp.linear.app/sse"
    },
    "github": {
      "type": "http",
      "url": "https://api.githubcopilot.com/mcp/"
    },
    "slack": {
      "type": "http",
      "url": "https://slack.mcp.claude.com/mcp"
    }
  }
}
```